**The skill listing in Claude Code**

The skill listing is the set of skills that Claude Code presents to Claude, normally by name and description. Every skill in the listing adds to your context on every turn. That cost applies whether Claude invokes the skill often or never. A skill's body, the instructions inside its `SKILL.md` file, is different: it loads only when the skill is used. The listing entry is the recurring part, so a skill that you no longer use is still worth turning off.